The platform team at a logistics company has built a guard plugin for Claude Code. Developers install mods of their own, and the team lead needs the company plugin's mods to run first on every machine, whatever anyone adds.

The `prependPlugins` setting handles this. It lists the managed plugins whose mods run before every mod a user installs, and they run in the listed order. One detail is easy to miss: when the key is set in managed settings, the list has to name `sec-default@builtin` to keep Claude Code's built-in guard.

```json
{
  "prependPlugins": ["acme-guard@acme-tools", "sec-default@builtin"]
}
```

With this in managed settings, `acme-guard` comes first and the built-in guard follows, both ahead of user-installed mods. Claude Code skips an id in managed settings whose plugin doesn't count as the organization's.